Deals, charges, invoices and commissions each show up in the tool names of a partner program plugin for Claude. On the deal side, the tools are `get_search_deals` and `manage_deals`. On the financial side, there are three: `charges_lookup`, `company_invoices` and `commissions`. These five deal and financial tools are part of EULER, a plugin found in the Claude marketplace that also gives access to a Partner Data Lake.